Two `resources/read` calls with different `uri` values are different requests, and an MCP client MUST NOT return the stored answer to one when asked the other. The same holds for two pages of a list fetched with different `cursor` values, or for `tools/list` versus `prompts/list`. In the 2026-07-28 Model Context Protocol specification, the rule follows from how a stored response is identified: the method plus the parameters that influence the result, together forming the cache key.